**Where can Claude Fable 5.2 and Claude Opus 5.6 control a desktop?**

*Evaluating both for GUI test automation. Platform list, please.*

The two models share one list. The computer use tool (screenshots plus mouse and keyboard control) is available, not beta, for Claude Fable 5.2 and Claude Opus 5.6 on:

- the Claude API
- Claude Models on Google Cloud, both Anthropic managed and Google managed
- Microsoft Foundry (hosted on Anthropic)
- Amazon Bedrock (bedrock-runtime)
- Claude Platform on AWS

Two platforms list neither model for computer use: Amazon Bedrock and Microsoft Foundry (hosted on Azure). The names are easy to confuse. Amazon Bedrock and Amazon Bedrock (bedrock-runtime) are listed separately, as are the two Microsoft Foundry hosting options, and in each pair only one carries Fable 5.2 and Opus 5.6.